`path` is a read-only String attribute of the `anthropic_beta_bedrock_memory` data source in the Anthropic Terraform provider. It is the hierarchical location of the memory within its memory store, for example `/projects/foo/notes.md`. Four rules apply to it: a path always starts with `/`, it is case-sensitive, it is unique within a store, and it is at most 1,024 bytes long.

```hcl
data.anthropic_beta_bedrock_memory.example.path
```